With the pods healthy on Amazon EKS, network engineer Fatima needs a private HTTPS front door for them and was planning to build a load balancer by hand. In the AWS example for Claude apps gateway (a working example, not a supported production deployment), an Ingress managed by the AWS Load Balancer Controller provisions the internal Application Load Balancer (ALB) for her. The core annotations are:

```yaml
alb.ingress.kubernetes.io/scheme: internal
alb.ingress.kubernetes.io/target-type: ip
alb.ingress.kubernetes.io/certificate-arn: <your-acm-certificate-arn>
alb.ingress.kubernetes.io/load-balancer-attributes: idle_timeout.timeout_seconds=3600
```

The `certificate-arn` annotation takes the ACM certificate for HTTPS. The 3600-second idle timeout leaves a margin above the gateway's streaming keepalive. Fatima also adds the example's `ip-address-type`, `inbound-cidrs` and `ssl-policy` annotations, which share the `alb.ingress.kubernetes.io/` prefix and cover address type, allowed networks and TLS versions.